`explain` is one of the components included in Explain by Scrimba, a plugin in the Claude marketplace. It creates a Scrimba video explainer. The plugin's listing describes this as an instantly generated video containing narration, animations, mermaid diagrams, LaTeX maths and precisely composed code walkthroughs. The video is rendered live on scrimba.com.